**Our Slack channel was put on a restricted runner pool. What should my Claude Tag Terraform resource say about it?**

Name the pool explicitly. Claude Tag is in beta for Claude Enterprise organizations, and in Anthropic's Terraform provider a channel or Slack workspace that stores a restricted runner pool must have its `environment_id` setting set to that pool's ID, which starts with `ccpool_`.

The data source for the channel or workspace returns the ID in `settings.environment_id`. Use `anthropic_beta_claude_tag_slack_channel` for a channel and `anthropic_beta_claude_tag_slack_workspace` for a workspace, then copy the value into the resource's `settings`. Omitting `environment_id` is not a neutral choice, since Terraform treats it as one of the settings to clear when absent, and clearing a restricted pool's ID fails.